**An MCP server asks for a new sign-in or another scope in Claude Code**

A connected MCP (Model Context Protocol) server may need more permissions than it was given, or may need the user to sign in once more. Claude Code reports the first case as `MCP server "<name>" needs additional permissions (scope: "<scope>") — run /mcp to re-authenticate` and the second as `MCP server "<name>" needs you to sign in again (run /mcp to re-authenticate)`. In both cases the command that handles it is `/mcp`.